Bluenote's Claude-powered agents check existing life sciences documentation against the latest regulatory guidelines, identify gaps, and propose opportunities for increased compliance and quality. Anthropic's case study on Bluenote also says that the agents securely retrieve data from clients' data warehouses and quality management systems, which provides end-to-end data traceability and consistency.